**A different credential line in the CLI's debug log**

Seeing `Authorization: Bearer <REDACTED>` in a request log, in the place where `X-Api-Key: <REDACTED>` used to appear, is the expected output of `--debug` in version 2.0.0 of Anthropic's `ant` CLI. That version uses Claude API version `2026-10-21` and treats keys from `--api-key-stdin` and from the `ANTHROPIC_API_KEY` environment variable alike: both go out as bearer tokens. Traffic routed through a gateway or proxy with `ANTHROPIC_BASE_URL` or `--base-url` carries the same header, so one that looks for `X-Api-Key` should be updated to take the key from `Authorization`.